A board game design partner on Claude Fable 5.1 gets its long sessions summarized by the app's own code. The summaries spend paragraphs on the assistant's probability explanations and reduce the designer's carefully worded rules to loose paraphrase.

For this client-side compaction, the recommended summarization prompt for Claude Fable 5.1 reverses that balance:

```text
Weight the two voices differently: keep what the user said, asked for, shared, or established carefully and close to their own words; your own explanations and reasoning can be condensed much further, to what they concluded or produced — as long as nothing in the six items above is dropped.
```

The designer's rules stay near their original wording, and a long dice analysis shrinks to its conclusion. The limit is the six items listed earlier in the prompt: difficulties, approaches, decisions and constraints, current state, open matters, and exact details. The prompt asks for completeness on those "even at the cost of length," so a problem the assistant solved is kept.